**Get Service Account: where the token comes from**

Get Service Account (`GET /v1/organizations/service_accounts/{service_account_id}`, a beta endpoint of the Claude API) requires an OAuth access token with the `org:admin` scope, and there are two ways to obtain one. The first is to log in with this command:

```bash
ant auth login --scope org:admin
```

The second is a workload identity federation (WIF) rule. An Admin API key is not a third option, since the endpoint does not accept that kind of key.